**Safety Cases, summaries, Safety Notices, responses: which of these can Anthropic remove from my EFS bucket?**

Through the `review` IAM role, Anthropic can permanently delete the first three. Your team's responses are out of its reach for deletion. In Enterprise Frontier Safeguards (EFS, in beta) customer-owned storage on Amazon S3, the role's access is:

- **`review-cases/`:** writes, reads and lists Safety Cases.
- **`review-summaries/`:** writes summaries.
- **`review-notices/`:** writes Safety Notices.
- **`review-responses/`:** reads and lists your team's responses.

The last prefix is read-only for this role, which can't write, change or delete a response. The `review` role also can't read a Transcript.